Get Session Thread (Amazon Bedrock), a beta Managed Agents endpoint of the Claude API, has an example 200 response with eleven top-level fields: `id`, `agent`, `archived_at`, `created_at`, `parent_thread_id`, `session_id`, `stats`, `status`, `type`, `updated_at` and `usage`. In that example, `type` is `"session_thread"` and `status` is `"idle"`:

```json
"status": "idle",
"type": "session_thread"
```